**Do unused MCP servers eat my context window?**

*Q: I've always kept my MCP server list in Claude Code tiny, since I understood that every tool's full schema gets loaded at startup whether I use it or not. Is that unavoidable?*

A: MCP Tool Search avoids it. This Claude Code mechanism saves context by putting off loading MCP tool schemas until they are needed. At startup, only the tool names and the server instructions load. When Claude decides to use a specific tool, it fetches that tool's full schema on demand. As a result, servers that sit idle during a session don't consume much context. You can run `/context` to see what is taking up space in your session's context window.